A fitness coaching app has verification code that copies a fixed list of eleven fields from each record of Anthropic's access. Its developer spots a record with an extra ID on it and wonders whether the list is now obsolete.

The list is still correct but incomplete. The Access Transparency transparency log (beta, read through the Compliance API) stores each event as a leaf, and a leaf version defines the fields that get hashed. Version `0x02` keeps the 11 required fields of version `0x01`: `id`, `type`, `created_at`, `accessed_at`, `organization_id`, `organization_uuid`, `workspace_id`, `accessor_department`, `reason_code`, `actor`, and `resource_details`. It adds a single optional field, `user_profile_id`. That value identifies the user profile under which the accessed or preserved data was created, for example:

```json
"user_profile_id": "uprof_01H7Z9W1CEpdPaGUP2rbg1XD"
```

The key enters the leaf only when the Activity Feed serves it as a string.